**Migration notes: leaving the preview version of mid-conversation tool changes**

Code written against an early preview of mid-conversation tool changes on the Claude API needs two updates, because the preview's beta header and its block shapes are both deprecated. The feature, still in beta, adds and removes tools between turns while the cached prompt prefix survives.

**1. Replace the header.** Two current headers exist:

| Header | How a tool is supplied |
|---|---|
| `inline-tools-2026-09-15` | by value or by reference |
| `mid-conversation-tool-changes-2026-07-01` | by reference; the only option on Bedrock Mantle and Vertex |

**2. Replace the blocks.** The current types are `tool_addition` and `tool_removal`, carried in a system-role message appended to `messages[]`. The Claude SDKs type them on `client.beta.messages`, so send these requests through that namespace.

**3. Adopt inline definitions where they are offered.** On the Claude API, Claude Platform on AWS, Claude Models on Google Cloud (Anthropic managed) and Microsoft Foundry, `inline-tools-2026-09-15` lets an addition carry a full definition. It supersedes any earlier definition with that name from that point on, and `tools[]` stays as first sent. In Python, where `tools` is the original array and `messages` is the history:

```python
messages.append({"role": "system", "content": [
    {"type": "tool_addition", "tool": {
        "type": "tool_definition",
        "definition": {
            "name": "get_weather",
            "description": "Call this when the user asks about current weather",
            "input_schema": {"type": "object",
                             "properties": {"city": {"type": "string"}}},
        },
    }},
]})

client.beta.messages.create(
    model="claude-opus-5-6", max_tokens=1024,
    betas=["inline-tools-2026-09-15"],
    tools=tools, messages=messages,
)
```

**4. Keep two tools on the reference path.** For the duration of the beta, the computer use and browser use tools can't be sent as a `tool_definition`. Declare them in `tools` and add them with a `tool_reference`.

The feature is available on Claude Opus 5.6, among other models, and not on Claude Sonnet 5.